**Q: Two Anthropic Java SDK versions seem to be dated June 9, 2026. Which one do I need for deploying managed agents and for credentials supplied as environment variables?**

You need version 2.40.0. Released on 2026-06-09, it added support for Managed Agents deployments and environment variable credentials to the Anthropic Java SDK. The other release from that day, version 2.39.0, covered different ground: support for claude-mythos-5 and claude-fable-5, server-side fallbacks on refusal, and client-side fallbacks middleware. A project pinned to 2.39.0 is one release short of Managed Agents deployments, so move it to 2.40.0 or later.